Ramp runs agents across its entire engineering lifecycle, according to its episode of Office Hours with Boris Cherny on claude.com. The agents write code, review it, monitor production, and root-cause incidents (trace them to their underlying cause). Cherny's guests were Ramp CTO Rahul Sengottuvelu and Staff Software Engineer Austin Ray, and they talked about Claude Code setups, loops versus dynamic workflows, and building with future models in mind.